**Is summing `list_cost` over a run's threads good enough for charging a workflow run back to an internal team? We're on Claude Managed Agents.**

Only as a partial figure. A workflow run (dynamic workflows, in beta) spreads its agents across session threads, and adding up those threads' `list_cost` falls short in two ways. The total leaves out session runtime, and each thread's figure is rounded separately before you add it, so the sum isn't exact.

For token usage, add up the counts in `usage` across the threads that carry the run's `workflow_run_id`. To see everything a session is charged for, consult Claude Managed Agents pricing. The field is `listCost` in the Java and PHP SDKs and `ListCost` in C# and Go.